**If I switch a long Claude request to streaming, won't all my downstream code that expects a normal `Message` object need rewriting?**

It won't. The Anthropic SDK can consume the stream on your behalf and hand back the complete `Message` object, identical to what a non-streaming Messages API call returns. In the Python SDK, the method is `get_final_message()`:

```python
client = anthropic.Anthropic()

with client.messages.stream(
    max_tokens=128000,
    messages=[{"role": "user", "content": "Write a detailed analysis..."}],
    model="claude-sonnet-5",
) as stream:
    message = stream.get_final_message()

print(next(block.text for block in message.content if block.type == "text"))
```

Only the call site changes; `message.content` is read as before. This pattern suits long requests, such as this one with `max_tokens=128000`, when you don't need to process stream events incrementally as they arrive.